**Does the Claude Messages API hand back the Word document itself when I use the `docx` Skill? I was going to write the response straight to disk.**

What comes back is a pointer to the document. An Agent Skill creates its output inside the code execution container and saves it there as a file. The Messages API response includes a file reference that carries a file ID.

Two steps remain after the request. First, extract the file ID from the response: generated files are listed as `bash_code_execution_output` items inside the `bash_code_execution_tool_result` block. Second, download the file with the Files API, which in the Python SDK looks like this:

```python
file_content = client.files.download(file_id=file_id)
file_content.write_to_file(output_path)
```

`output_path` is the local path where you want the document saved.